Tracking error, together with the active contribution behind it, shows what an allocation difference actually does to a portfolio. Getting those figures requires a benchmarked risk call, so Claude is directed to benchmark the risk read against the closest model returned by the allocation read. That call is one of the allocation, risk, scenario and fund-health reads run after the portfolio has been saved to the analytics platform, in Step 2b of the portfolio-rebalance-review skill in Anthropic's Claude for Financial Advisors plugin.